**Decision guide: should this self-hosted agent set `speed` to `"fast"`?**

In self-hosted Claude Managed Agents, an agent asks for fast mode by giving `speed` (`Speed` in C# and Go) the value `"fast"`. Two conditions must both be met. The server has to accept fast mode for the model, or saving fails with `fast speed not supported for model`. The inference provider has to serve the model in fast mode, or the agent saves and its turns can fail. Begin with the server's `inference.provider` value.

**`anthropic`, or `gateway` with the `anthropic-messages` format.** Acceptance is on by default for Claude Fable 5.2, Claude Opus 5.5 and Claude Opus 5. Claude Opus 4.6 takes the setting yet runs at standard speed. Claude Opus 4.8 is refused by the server, the same way the Claude API refuses it.

**`bedrock`, or `gateway` with another format.** Fast mode starts switched off. When the provider does serve a model in fast mode, set `fast_supported` to `true` in that model's entry.

**`vertex`.** Fast mode is unavailable, so leave the field out.

**`foundry`.** Fast mode comes as its own model. All requests to it run in fast mode and are billed above the standard price. Do not put `fast_supported` on the standard `claude-opus-5-5` model, since doing so makes every turn fail for agents that request fast mode.

Acceptance can also be lost later. If the server stops accepting fast mode for a model, for example following a provider change, agents that already exist carry on at standard speed and no error appears.